Nadia runs simulations that take two or three hours. When she asked Claude Code to hand a run to a subagent, a helper agent that works on a delegated task, the job kept dying at the sixty-minute mark. Her workaround was to chop each simulation into short pieces or to launch it from the main session.

Neither is needed from Claude Code 2.1.260 (September 3, 2026). That release removed the one-hour time limit on background commands started by subagents. Such commands now run until they exit or are stopped, which matches how background commands behave in the main session.

Nadia can check her version with `claude --version` and let the subagent start the full simulation in the background. Because the hour limit no longer ends a command, one that never exits by itself, such as a development server, keeps going until it is stopped.